**Q: How can I see which tools changed after an MCP refresh? TypeScript Agent SDK.**

Read `added` and `removed` on each entry that the `RefreshMcpTools` tool returns. `RefreshMcpToolsOutput` is an array, and every entry identifies its MCP server by `server`. Alongside the required `status`, four optional fields give the details:

```typescript
type RefreshMcpToolsOutput = Array<{
  server: string;
  status: "refreshed" | "error" | "not_connected";
  toolCount?: number;
  added?: string[];
  removed?: string[];
  error?: string;
}>;
```

`added` lists the tool names that this refresh brought in, and `removed` lists the ones that it dropped. `toolCount` is the number of tools now available from that server. `error` explains why the refresh failed or why the server was unavailable. Since any of the four can be absent, guard for undefined before using them.